If a TypeScript client's tool loop for Claude Managed Agents exits immediately on start, check the order of operations. A loop that begins by reading the history, finds the last turn finished and quits is behaving as the reference custom tool loop is designed to. The fix is to send the `user.message` before launching it. The habit of opening the stream first and sending the message second belongs to the simple streaming loop.